**Q: I have a Claude Code plugin sitting in a folder on my machine. Can my Python app built on the Claude Agent SDK use it, or do plugins only work outside the SDK?**

Your app can load it. Claude Agent SDK for Python 0.1.5 added programmatic loading of Claude Code plugins. You specify plugins in the `plugins` field of `ClaudeAgentOptions`, the SDK's options type, using the `SdkPluginConfig` type, which supports loading local plugins by path. This let SDK applications extend their functionality with custom commands and capabilities defined in plugin directories. Point the configuration at your plugin's local path, and use version 0.1.5 or later of the Python SDK.